**Our Claude Desktop users get a 1M context choice in the model picker. We serve Desktop from the Claude apps gateway. How do I take it away?**

Set `CLAUDE_CODE_DISABLE_1M_CONTEXT` to `"1"` in the gateway's `gateway.yaml`, inside the `env` block under the managed policy's `cli` key:

```yaml
managed:
  policies:
    - match: {}
      cli:
        env:
          CLAUDE_CODE_DISABLE_1M_CONTEXT: "1"
```

Then check your `models` list. An entry you added by hand whose `id` ends in `[1m]`, such as `corp-sonnet[1m]`, is still served by the gateway with the variable set, so delete that entry as well.

The setting isn't limited to Claude Desktop. Every developer the policy matches also receives the variable in their terminal Claude Code sessions.